Vani by Zoho, a Claude marketplace plugin for diagrams, workflows and Spaces in Vani, includes four database tools in its published tool list. They are `createDatabaseTable`, `createDatabaseTableColumn`, `createDatabaseTableQuery` and `createDatabaseTableRecord`. Every one of the four names begins with `createDatabaseTable`, and three of them add a suffix: Column, Query or Record. The list also has a separate tool called `createTable`.